Sometimes a document contains no passage that matches what Claude was asked to extract. The prompt can plan for that by supplying a statement to use instead, such as "No relevant quotes found." In an example where Claude reviews a privacy policy for GDPR and CCPA compliance, that line ends the extraction step. A second step follows, in which Claude refers to the quotes by number and is told, "Only base your analysis on the extracted quotes." Together these steps make up a quote-extraction prompt, an application of using direct quotes for factual grounding to reduce hallucinations.